**Decision guide: four design choices in an always-on agent**

The recommendations below come from Anthropic's November 13, 2026 guide "Building always-on agents." In its design, a handler writes events to a durable list called the event inbox, and a worker reads them and starts runs, the agent's periods of work.

**Where does a check belong?** A lightweight check can run in the handler. Anything deeper, such as looking for prompt injection, should wait for the run. The reason is speed: the handler should acknowledge events quickly, since webhook providers and some other sources count a slow response as a failure.

**What happens to an event that shows up mid-run?** Three options exist: push it to the next run, fold it into the current run, or interrupt and restart. Starting another worker is not among them. Each inbox should have only one active worker at a time, which prevents duplicated work and runs that overwrite each other.

**Which kind of timer fits?** Timers work with the inbox to make the agent proactive and generally fall into two categories. A deadline that the agent sets for itself, like checking in on a reply, is a follow-up. A task that recurs on a known cadence, like a daily newsletter, is a schedule, and its record must also track recurrence even if the schema is otherwise similar. Both belong in their own durable store, usually another database table, because the inbox should hold only events ready to be worked on.

**Should a piece of information go into memory?** As a rule of thumb, it should only if the agent can't look it up again. For data held in another system, such as an issue tracker, save a pointer.